**Skill descriptions after compaction in Claude Code**

Skill descriptions are part of what Claude Code loads into context before the user types anything. When a session is compacted, meaning its conversation history is summarized to fit the context window, Claude Code rebuilds these descriptions from the user's current skills and reloads them. This behavior requires Claude Code v2.1.304 or later.